**Same edit, two models, two outcomes**

A PHP application rewords a tool description and resends earlier thinking blocks. Claude Sonnet 5.6 rejects that request with a 400 error, whereas Claude Sonnet 5.5 could either reject or accept it. The blocks failed the prefix check in both cases, and the default result follows the model that the request goes to. To pick the result yourself, send the beta header `thinking-binding-controls-2026-08-01` and set `prefixMismatchBehavior`. Java uses that spelling too, C# and Go use `PrefixMismatchBehavior`, and the API field is `prefix_mismatch_behavior`.